**Who am I supposed to contact when `axt-verify` ends with status `1`, and what should I hang on to?**

Report it to your Anthropic account representative or Anthropic support at support.claude.com, and keep both the state file and the output. `axt-verify` is Anthropic's open-source verifier for the Access Transparency transparency log (in beta), and status `1` means a verification failure. Handle it as a security finding, not a transient error.

One pattern needs a check before you escalate. When every new event fails because its inclusion proof does not reproduce the signed root hash, your release may be too old to rebuild the log's newest leaf version, the format in which events are committed. Rule that out first. If it is not the cause, or the failure is of any other kind, report it.